**Inline, link or leave out: deciding where content goes on a hillclimb results page**

In the Claude API eval workflow, a hillclimb improves an app round by round, scoring each variant on a train split and a held-out test split. A custom results page is an HTML page built in addition to the standard `report.html`. Each piece of content on it gets one of the following treatments.

| Content | Treatment |
|---|---|
| A score cell | Link it to its trace file where one exists |
| A round | Show the first line of its `change.md` and its diff |
| What a case expects | Show beside the grade, unless the app under test can read the flow directory |
| Grader reasoning | Show beside the grade; for a test-split case, link only |
| Transcripts, tool results, large artifacts | Link |
| The artifact that a grade depends on | Inline, unless it belongs to the test split |
| Transcript lines | Quote only where `change.md` already quotes them |
| Side-by-side transcript view | Add only when the user asks |

Two separate concerns drive these choices. The first is size: inlined transcripts and tool results multiply by cases x reps x rounds, so the page balloons. The second is leakage. The custom page is written to the flow directory, so expected answers stay off it whenever the app under test can read that directory. Test-split transcripts, artifacts and judge explanations are never quoted or embedded, and the session that proposes changes does not open them either.

When two rows seem to conflict, the test-split rule wins. An artifact may be exactly what a grade depends on, yet if the case is held out, the page carries a link to the file and nothing more.